**Data model note: a table for scheduled runs in Managed Agents**

A scheduled deployment in Claude Managed Agents starts runs on a schedule, and each run tries to create a session. An application that records these runs from webhooks needs one row per run.

**Key.** Use `data.deployment_run_id`. A run's `deployment_run.started` event and its closing event, either `deployment_run.succeeded` or `deployment_run.failed`, carry the same value. Delivery order is not guaranteed, so either event should be able to create the row.

| Column | Filled on | Value comes from |
|---|---|---|
| `run_id` | any `deployment_run.*` event | `data.deployment_run_id` |
| `session_id` | `.succeeded` | the fetched deployment run's `session_id` |
| `error_type` | `.failed` | the fetched run's `error.type` |
| `error_message` | `.failed` | the fetched run's `error.message` |

**Naming the outcome column.** Call it `session_created`, not `job_done`. The `.succeeded` event says that the run created its session, and `.failed` says that it did not. Progress of the work itself comes from subscribing to the events of the session whose ID is stored in the row.

**Rows that never appear.** Manual runs emit no `deployment_run.*` events, so a table built from webhooks holds scheduled runs alone.

**Deployment state belongs in a second table.** A failed run does not always stop the schedule. The deployment pauses by itself only when a scheduled run fails with a non-recoverable error: an archived subagent, or an environment that is archived or missing. Recoverable failures, rate limits among them, leave it running. Mark the deployment paused on `deployment.paused`, which fires for automatic and requested pauses alike, and clear the mark on `deployment.unpaused`, which means the schedule resumes. Confirm either change by fetching the deployment.